A base64 `image` block is the form in which Claude's token counting endpoint accepts a picture. In Anthropic's Python SDK, the block goes in the user message next to any text blocks:

```python
import base64
import httpx2

image_url = "https://platform.claude.com/docs/images/vision-example.jpg"
image_data = base64.standard_b64encode(httpx2.get(image_url).content).decode("utf-8")

client = anthropic.Anthropic()

response = client.messages.count_tokens(
    model="claude-opus-5-6",
    messages=[
        {
            "role": "user",
            "content": [
                {
                    "type": "image",
                    "source": {
                        "type": "base64",
                        "media_type": "image/jpeg",
                        "data": image_data,
                    },
                },
                {"type": "text", "text": "Describe this image"},
            ],
        }
    ],
)
print(response.json())
```

This request returns `{ "input_tokens": 1028 }` on `claude-opus-5-6`. Blocks with a `url` or `file` source are rejected with an `invalid_request_error`.